Rahul maintains the approved MCP server list for a logistics company's Claude Code users and wants to permit a claude.ai connector. He tries its display name, which includes a dot and a space, the way a colleague did when blocking one.

The two lists validate names differently. In `allowedMcpServers`, `serverName` may contain only letters, numbers, hyphens, and underscores, so a display name such as `claude.ai Slack` doesn't qualify. Only `deniedMcpServers` takes such strings. For a claude.ai connector that Claude Code fetches itself, Rahul uses a `serverUrl` entry, replacing the example address with the connector's URL:

```json
{
  "allowedMcpServers": [
    { "serverUrl": "https://mcp.example.com/*" }
  ]
}
```

Connectors that a cloud host delivers to self-hosted sessions are a separate case, with their own entries documented under "Connector traffic leaves your network".